**After moving a conversation to another Claude model I see `model_binding_mismatch` entries, and once an `organization_binding_mismatch`. What did I break?**

Nothing. These are `thinking_dropped` entries in the `input_transformations` array, which the Claude API returns with the beta header `thinking-binding-controls-2026-08-01`, and neither reason is yours to fix.

`model_binding_mismatch` means that the model you called can't read thinking blocks from the model that produced this one. Carry on sending the whole conversation. `organization_binding_mismatch` means that a different account produced the block, which led the API to drop it.

The reason that does point at your code is `prefix_binding_mismatch`. When you write the handler, have it skip any entry with a `type` or `reason` that it doesn't recognize.